**Q: Every single request I send to Fable 5.2 comes back as `invalid_request_error`, even a one-line hello. I've stared at my JSON for an hour. What am I missing?**

Look at your data retention configuration before touching the payload again. Fable 5, 5.1 and 5.2 and Mythos 5, 5.1 and 5.2 require 30 days of data retention. When the organization or workspace is set to zero data retention (ZDR), or to any period shorter than 30 days, the Claude API rejects all requests to these models, valid ones included, with `400 invalid_request_error` and this message:

```
In order to access this model, your organization or workspace must have data retention enabled.
```

Using these models under ZDR is possible only when Anthropic has expressly authorized it.